**Questions and answers on Zoom Phone granular scopes**

These answers come from the granular OAuth scopes reference in the Zoom plugin (anthropics/knowledge-work-plugins), which lists scopes per Zoom API endpoint.

**Does call queue analytics have its own scope?** It does not. List call queue analytics shares `phone:read:list_call_queues:admin` or `phone:read:list_call_queues:master` with List call queues. Recordings are separate, since Get call queue recordings uses `phone:read:list_call_queue_recordings:admin` or `phone:read:list_call_queue_recordings:master`.

**Is there a `:master` scope for updating a call queue?** None is listed. Update call queue details shows `phone:update:call_queue:admin` alone. Create a call queue (`phone:write:call_queue`), Get call queue details (`phone:read:call_queue`) and Delete a call queue (`phone:delete:call_queue`) each come with either `:admin` or `:master`.

**Which scope does Get call element use?** It uses `phone:read:call_log:admin` or `phone:read:call_log:master`, the same pair as Get call log details, Get call history and Get call history detail. The reference shows no unsuffixed `phone:read:call_log` for these endpoints.

**Is adding a client code a write operation?** The reference places it under update. Add a client code to a call log and Add a client code to a call history use `phone:update:call_log:admin` or `phone:update:call_log:master`.

**What do the Carrier Reseller endpoints use?** Activate phone numbers uses `phone:update:carrier_number`, Create phone numbers uses `phone:write:carrier_number`, Delete a phone number uses `phone:delete:carrier_number`, and List phone numbers uses `phone:read:list_carrier_numbers`. All four take an `:admin` or `:master` suffix.